In the Claude Messages API, interleaved thinking is on by default. The term means reasoning that Claude does between tool calls, after one result arrives and before the next call or the final answer. It is part of adaptive thinking, so no separate switch turns it on. With the Python SDK and Claude Opus 5.6, this argument to `client.messages.create` sets adaptive thinking and makes summaries of the reasoning readable:

```python
thinking={"type": "adaptive", "display": "summarized"}
```

Claude Opus 4.5 and Claude Haiku 4.5 are exceptions: they interleave only with the deprecated extended thinking and a beta.